**Q: New Mac user here. Claude Code is giving me API key errors and mentions something about a keychain. What am I supposed to do?**

A locked macOS keychain can accompany API key errors in Claude Code, and the message is pointing you to the command that unlocks it. Claude Code 2.0.30 (October 30, 2025) added a hint for exactly this case: when an API key error occurs on macOS and the keychain is locked, it suggests running this command:

```
security unlock-keychain
```

The hint is specific to macOS with a locked keychain. It was added in 2.0.30, so earlier versions of Claude Code did not include that suggestion.